When a user hits their spend limit, the Gateway answers with a 429. As of Claude Code 2.1.333, that response states the reason in a dedicated field: `error.details.error_code` carries the value `spend_limit_reached`. Reading this field identifies the 429 as the one for a user's reached spend limit.

```
error.details.error_code: spend_limit_reached
```